`Anthropic.Models.Beta.Agents.Type` and `Anthropic.Models.Beta.Environments.Type` are new names for two existing beta enums in v13 of the Claude API C# SDK (API version `2026-10-21`). Both belong to optional properties with a single value. Unlike required ones, which became constants, optional properties such as `BetaManagedAgentsGlobToolConfigParams.Type` retain an enum.

| v12 | v13 |
| --- | --- |
| `BetaManagedAgentsBashToolConfigParamsType` | `Anthropic.Models.Beta.Agents.Type` |
| `BetaPackagesType` | `Anthropic.Models.Beta.Environments.Type` |